**I've just finished my first MCP server. Is there anything I should run against it before hooking it up to Claude?**

Yes, run the MCP Inspector first. Before you connect the server to Claude as a custom connector, use the Inspector for three checks: verify that the server complies with the protocol, exercise its auth flow, and inspect the schemas of its tools. The Inspector has a command-line mode that you run from a terminal against your server's URL while the server is running, and its documentation is at https://modelcontextprotocol.io/docs/tools/inspector. Once those checks pass, add the server to Claude by its URL and test it against the real client.